**I've always assumed one tool call per Claude API response. My loop reads the first `tool_use` block and replies. Is that fine?**

That assumption is wrong, and the loop needs fixing. Claude can request multiple tools in a single response, so one response may hold several `tool_use` blocks, each of which is a request for your code to run a tool.

Go through every `tool_use` block, handle all of the calls before continuing, and send all of the results back in a single `user` message. If Claude asks for `get_weather` and `search_database` in the same response, run both, then put both `tool_result` entries in one `user` message. Don't reply after the first call, and don't spread the results over separate messages.